During a pilot, a nonprofit's lone IT generalist watched a colleague enter the code at microsoft.com/devicelogin, only for the login to break at the point where the app should receive its token. The pilot uses Claude Desktop on 3P with Microsoft Foundry and in-app Entra ID sign-in.

A failure at the token step points to the app registration. She opens it under **App registrations** in the Microsoft Entra admin center (https://entra.microsoft.com) and confirms that the **Azure Cognitive Services** permission is both granted and consented. Because her colleague uses the device-code flow, the default value of `inferenceFoundryAuthFlow`, she also confirms that **Allow public client flows** is enabled. That second check applies to device-code sign-in; the browser flow works with **Allow public client flows** disabled.